The `fallbacks` parameter provides server-side fallback for Claude requests, and Amazon Bedrock's `bedrock-runtime` endpoint does not support it. Leave the parameter out of requests sent to that endpoint, which serves the `InvokeModel` and `Converse` APIs. The replacement on `bedrock-runtime` is the client-side fallback pattern, which places fallback on the client's side instead of the server's.